To turn a large objective into finished work, Anthropic's agentic system for knowledge work divides the job into parts and runs them simultaneously. Each part goes to a subagent, meaning a separate Claude instance that handles one portion and reports back, which is how Claude gets through large amounts of information quickly. A plan made at the outset gives Claude something it can check results against along the way. The product that works this way is Claude Cowork.